**Continuous integration steps for the Browser Use Demo**

The test README of the Browser Use Demo, in Anthropic's claude-quickstarts repository, gives three steps for running the suite in continuous integration (CI). Dependencies are installed with the `test` extras, the tests run with coverage reported in both `xml` and `term` formats, and a coverage badge is written to `coverage.svg`.

```bash
# Install dependencies
pip install -e ".[test]"

# Run tests with coverage
pytest tests/ --cov=browser_tools_api_demo --cov-report=xml --cov-report=term

# Generate coverage badge
coverage-badge -o coverage.svg
```